High-yield does not mean guaranteed to be tested, because cram mode, the schedule that favors such topics over full coverage, ranks them by historical subject frequency. Passing is not promised either, since a plan is only a scaffold and the student has to do the work. These two limits, no exam prediction and no pass guarantee, are stated by the study-plan skill of Anthropic's claude-for-legal law-student plugin about itself.